**The customer asked for quantity breaks, but our intake form only captured one quantity. I assume Claude for Manufacturing's quote-build skill fills in sensible break points?**

It doesn't. When `quantities` on the intake form holds a single entry while the ambiguous register shows that breaks were requested, quote-build tells Claude to quote what is there and say plainly that the breaks were not captured. Inventing the missing quantity points is ruled out. A related rule covers other unclear fields: if `ambiguous_register` carries an entry on a field the quote depends on, Claude quotes against one value, names which value it used, and states the other one explicitly rather than silently picking. The intake form applies the same discipline to a customer's conflicting statements.